**Getting a `.dump.age` file into PostgreSQL**

*New here. My self-hosted Claude Managed Agents backup ends in `.dump.age`. How does that get into Postgres for a test load, and does the method change between Kubernetes and Docker Compose?*

The file is encrypted with the `age` tool, so both platforms decrypt it first and pipe the output into `pg_restore`. Use `age` 1.4.0 or later. The decrypting half is identical on both:

```bash
age -d -i cma-backup.agekey cma_server-<old-version>.dump.age
```

On the other side of the pipe, both run `pg_restore` with `--no-owner --exit-on-error`, targeting a second database whose name ends in `_restored`. The two file names are placeholders: substitute the path of your backup key for `cma-backup.agekey` and the path of your backup for `cma_server-<old-version>.dump.age`. Don't start a server on that second database.